Three custom tools power a data team's SQL assistant, and two of them carry long text: `write_query` and `write_migration`. The developer searches for one request-wide switch that shows their arguments as Claude types them.

On the Claude API, fine-grained tool streaming does this, and it takes two settings. Each user-defined tool that needs it gets `eager_input_streaming` set to `true` in its definition, and the request itself has streaming enabled, for example through `client.messages.stream(...)` in the Python SDK. Here both long-text tools get the field, and the third tool is left alone.

```python
write_query = {
    "name": "write_query",
    "description": "Save a SQL query",
    "eager_input_streaming": True,
    "input_schema": {
        "type": "object",
        "properties": {"sql": {"type": "string"}},
        "required": ["sql"],
    },
}
```

The API then sends the input without buffering or validating it, so the client must be ready for partial or invalid JSON.